**Running `/fast` while Claude is working in Claude Code**

Fast mode turned on during a running turn doesn't speed up that turn in Claude Code. The turn finishes at standard speed, and the charge for first enabling fast mode (the conversation so far billed as a cache write at fast mode pricing) lands on the first request of your next turn. There is a separate effect when `/fast` also switches your model. Each model has its own prompt cache, so that switch starts a fresh cache from the next request within the running turn.